A logistics company summarizes drivers' route notes by calling Claude through its AWS account. The developer is about to adopt Claude Opus 5.6 and assumes that rules about storing data concern only customers who call Anthropic directly.

They reach further than that. Claude Opus 5.6 requires 30-day data retention unless the organization is eligible to use it with zero data retention (ZDR), and the requirement also applies on cloud platforms, where data retention might need to be turned on.

Amazon Bedrock has an additional detail: retention that an account already turned on for another model can also apply to Claude Opus 5.6. Before switching to `global.anthropic.claude-opus-5-6`, the model's ID for `bedrock-runtime`, the developer should review how data retention works on Amazon Bedrock and what the account has enabled. Teams in AWS GovCloud (US) should also check who can use the model there.